Amara builds the workstation image for a robotics company and configures everything with provisioning scripts that lay files onto disk. She wants Claude Code's plugin policy to be one more file in that process. The company's infrastructure group would also like to contribute its own piece without editing hers.

The managed settings file is the delivery mechanism that matches this workflow. Managed settings are the policy that every machine in an organization reads, and they decide which plugins Claude Code installs and allows. Amara writes a `managed-settings.json` containing keys such as `extraKnownMarketplaces` and `enabledPlugins`, then has her script place it at the platform's system path, which differs per platform.

For the infrastructure group, Claude Code supports a drop-in directory named `managed-settings.d/`, located beside `managed-settings.json`. Additional files can be added there, which lets a file-based policy be split across teams.